`errors.As(err, &apierr)`, with `apierr` declared as `*anthropic.Error`, tells a Claude API Go SDK caller what kind of failure occurred. A true result means the API sent a non-2xx response. A false result on a non-nil `err` means a transport-level error, such as a `*url.Error` wrapping a `*net.OpError`, and not an API error response.

```go
var apierr *anthropic.Error
if errors.As(err, &apierr) {
    // API error response
} else {
    // transport-level error (*url.Error wrapping *net.OpError, etc.)
}
```